The same two words, "Not eligible", answer both data handling questions about files stored for use with Claude. The answer holds under zero data retention, and it holds again under HIPAA. To tell which traffic it describes, look at the request path: the applicable endpoint is `/v1/files`. That path belongs to the Files API on Claude Platform, the feature for uploading a file once and referring to it afterward by its `file_id`.